Because permission to view and send rate limit increase requests applies to the account rather than to a workspace, workspace-level IAM grants on Claude Platform on AWS miss it, `List*` and `Create*` wildcards on workspace ARNs included. Two approaches work. You can allow `aws-external-anthropic:ListAccountRateLimitIncreaseRequests` and `aws-external-anthropic:CreateAccountRateLimitIncreaseRequest` in a statement with `"Resource": "*"`, or you can use the managed policy that grants both, `AnthropicFullAccess`. Don't assume another AWS managed policy does the same; only its policy document tells you.